**Q: I'd like a "show reasoning" panel in our chat UI, and a teammate wants to pull values out of the same text. We're coming from Claude Opus 4.8 to Claude Fable 5.2. Are both ideas OK?**

The panel is fine, but the extraction isn't. When you migrate to Claude Fable 5.2, any code that parses the `thinking` field should handle it purely as display text: something to show a person, not something for program logic to depend on. Audit whatever parsing you brought over from Claude Opus 4.8 with that rule in mind.

To fill the panel, set `thinking.display` to `"summarized"` in the request. Claude Fable 5.2 then returns readable summaries of its thinking. Pick those blocks out by their `type`, render the non-empty ones, and still send all `thinking` blocks back unchanged on later turns.